Four elements used together (automated monitoring, KPMG human oversight, governance controls, and independent assurance) make a framework stronger and more resilient than any of them would alone, according to Todd Lohr, KPMG US Head of Client Technology & Innovation. He made the argument in a November 23, 2026 interview while explaining how KPMG's Trusted AI approach and risk management processes will accommodate a new tool. KPMG views that tool, the automated misuse review in Anthropic's Enterprise Frontier Safeguards, as naturally extending Trusted AI and enhancing those processes.